**Q: Suppose I ask the Data Analyst plugin's `/analyze` something meaty, like why our conversion rate is dropping. How will the write-up be laid out?**

A question like "What's driving the drop in conversion rate?" is what the `/analyze` skill in Anthropic's Data Analyst plugin calls a full analysis, meaning multi-dimensional exploration, trend analysis or comparison. For that level the skill tells Claude to lead with the key finding or insight. Supporting material follows, in the form of data tables, visualizations or both. Claude is also instructed to note the methodology and any caveats, and to suggest follow-up questions.